A graduate student writing about AI in cybersecurity wants an example of a defense that gets better after it makes a mistake. Anthropic's customer case study on Doppel supplies one. Doppel is listed as a small software company in North America, and the product named is the Claude Agent SDK. To keep pace with attackers, Doppel built a self-healing phishing defense, a system that learns from real-world email threats. Claude's part is the most demanding one: within Doppel's harness, Claude models diagnose detection failures and propose fixes. Claude helps identify the pattern behind an attack and suggests changes that help Doppel detect similar threats in the future. Doppel needs this because attackers use AI to launch new campaigns in minutes, and its accuracy cannot slip while its defenses improve.